**Q: I was told I need to set up a marketplace before I can even test the Claude Code plugin I'm writing. True?**

No, a marketplace isn't needed to run a plugin you're developing. Claude Code can load it directly from disk or from a URL:

- `--plugin-dir` loads a directory or a `.zip` archive for one session.
- `--plugin-url` fetches a `.zip` archive from a URL for one session.
- `claude plugin init` scaffolds a plugin under `~/.claude/skills/` that loads across sessions.

The two flags last for the session you start with them. For a plugin that keeps loading without a flag, run:

```bash
claude plugin init my-tool
```

This creates `~/.claude/skills/my-tool/`. Plugins in that skills directory load when a session starts, unless your administrator has blocked skills-directory plugins.